A team building an invoice-sorting service runs it for four hundred small businesses, and an engineer has started sketching a script that would register a separate profile for each of them. The team already plans to use Enterprise Frontier Safeguards (EFS) on Claude Platform, and it holds the key and the bucket for that setup itself.

The script may not be needed. On Claude Platform, a single user profile can stand for the entire application under EFS when two conditions are both true. First, the team answers No to the question about its end users. Second, the team is the party that holds the key and bucket. With both in place, the invoice service gets one user profile approved and sends that profile's ID on every request, in the `anthropic-user-profile-id` header.